Catching problems early and spotting trends call for two different intervals when an organization runs an AI pilot. Weekly tracking of the pilot's success metrics serves the first goal, and a monthly review serves the second. Any adjustment that follows should come from what the data shows, not from assumptions. Accountability and greater confidence in AI initiatives are the stated results. This advice appears in "Step 1: Lay the foundation," part of the Enterprise AI Transformation Guide published by Anthropic.